**Who can restart usage on a Claude Enterprise plan**

Owners, Primary Owners, and custom roles whose Billing permission is set to "Can manage" are the people who can act when usage stops on a Claude Enterprise plan. What they do depends on the plan type. On a self-serve plan they buy more credits or raise a spend limit, which is a cap on the organization's or a user's spending. On a sales-assisted plan they can raise the limit that was reached. A custom role qualifies when its Billing permission is at the "Can manage" level.